A university IT administrator named Tomasz is scoping an internal tool that touches his institution's Zoom account. Before writing anything, he asks how many account-level permissions Zoom offers and how they differ.

The classic OAuth scopes reference in the Zoom plugin, part of Anthropic's knowledge-work-plugins repository, lists three in its Account category. A scope is a named permission that an app requests. `account:master` is described as "View and manage sub accounts". `account:read:admin` is described as "View account info". `account:write:admin` is described as "View and manage account info". The descriptions give Tomasz a first sort: the first concerns sub accounts, the second concerns viewing account info, and the third adds managing that info. He then checks the list of associated APIs under each scope in `skills/oauth/references/classic-scopes.md` to confirm that the calls his tool makes appear there.